**Why a nightly job dies after it reports a failure**

Aisha runs a scheduled TypeScript job that asks an agent for schema-shaped JSON. One night her loop logged a failed result, and then the process still exited with an uncaught exception.

In the Claude Agent SDK, a single-shot `query()` throws (TypeScript) or raises (Python) after yielding an error result. One such result has the subtype `error_max_structured_output_retries`, which means no valid structured output remained after multiple attempts. Checking messages inside the loop doesn't catch the exception, so Aisha wraps the whole loop in `try`/`catch` (`try`/`except` in Python):

```typescript
import { query } from "@anthropic-ai/claude-agent-sdk";

const schema = {
  type: "object",
  properties: { total_count: { type: "number" } },
  required: ["total_count"]
};

try {
  for await (const message of query({
    prompt: "Count the TODO comments in this codebase",
    options: { outputFormat: { type: "json_schema", schema: schema } }
  })) {
    if (message.type === "result") console.log(message.subtype);
  }
} catch (error) {
  console.error(`Session ended with an error: ${error}`);
}
```